Family historians on a genealogy site leave remarks on ancestor pages, and an editor publishes them every Friday. The backend sends each remark to the Claude API separately the moment it arrives, even though nobody reads the verdict for days, and the developer wants a smaller bill.

Batched content moderation suits this case. It is the option to consider when real-time moderation isn't necessary and the aim is to reduce costs. In place of one API call per message, several remarks are placed in the context of a single prompt, and Claude is asked to assess which of them should be moderated. Anthropic's Python example does this with `claude-haiku-4-5-20251001` in one `client.messages.create` call and asks for a JSON object listing the violating messages.

Batch size deserves testing: bigger batches can lower costs but might slightly reduce quality.